**Q: Which Zoom meeting events does the Zoom plugin's webhook handler react to?**

Four of them, and only for meetings it is tracking. The webhook example in the Zoom plugin (anthropics/knowledge-work-plugins) has a `switch` with cases for `meeting.started`, `meeting.ended`, `meeting.participant_joined` and `meeting.participant_left`.

The two participant cases log a name and carry comments marking them as the places to track and update attendance. The `meeting.ended` case also cleans up by removing the meeting from `trackedMeetings`, the Set of meeting IDs the server follows:

```javascript
case 'meeting.ended':
  console.log(`🏁 Meeting ended: ${payload.object.topic}`);
  // Handle meeting end, cleanup
  trackedMeetings.delete(meetingId);
  break;
```